Confirming that a Claude Managed Agents session restarted and completed after a spend-cap increase comes down to three event types. The restart appears as `session.status_running`, further tool calls as `agent.tool_use`, and the next stop as `session.status_idle`, where `end_turn` signals completion and `budget_reached` signals that the cap fired first. Anthropic's cookbook example completed at a list cost of $1.83 under its $5.00 limit. These events come from opening the Python SDK's `client.beta.sessions.events.stream` again (beta):

```python
with client.beta.sessions.events.stream(
        session.id, betas=["managed-agents-2026-04-01"]) as stream:
    for ev in stream:
        if ev.type == "session.status_idle":
            finished = ev.stop_reason.type == "end_turn"
            break
```